**Q: I've been reading about Cognition and keep wondering what they were betting on at the start. Did the models of the time support it?**

Cognition's founding bet was that agents should run in the cloud for hours at a time. For the company's first year, the models weren't ready for that. Silas Alberti, SVP of Research at Cognition, said that Claude Fable 5 makes the full version of the bet viable, and that some of it is already in the product, which is Devin, Cognition's autonomous AI software engineer. In a claude.com article dated July 10, 2026, he added: "A lot of these things we've always wanted to build at the company are now possible."